A project cannot switch claude.ai connectors back on in Claude Code once a user or an organization has switched them off in settings. Writing `false` in the project file leaves them disabled, because a single `true` in any settings file, including user-level or managed-level settings, applies. The key that works this way is `disableClaudeAiConnectors`, which covers the connectors Claude Code fetches itself.